# Code review: a timestamp watermark that can skip plugins

**Change under review.** An inventory job for a Claude Enterprise organization calls the Plugins API with an Enterprise Admin API key. It remembers when it last ran and asks only for plugins created after that time:

```
GET /v1/organizations/plugins?created_at[gt]=2026-09-01T00:00:00Z
```

**What is correct.** The endpoint is the right one: it lists plugins from the organization's marketplaces and from members' personal marketplaces, in descending `created_at` order, and the key carries the required `read:plugins` scope. The filter is valid too. `created_at[gt]`, `created_at[gte]`, `created_at[lt]` and `created_at[lte]` all accept RFC 3339 timestamps, and they combine with `owner_type`, `owner_user_id` and `marketplace_id` using AND.

**Blocking issue.** The job assumes that a plugin appearing after the last run also has a later `created_at`. That is not guaranteed. A plugin might enter the list with a `created_at` earlier than the time of the previous listing, and the watermark would filter it out.

**Requested change.** Fetch the full list on each run and compare `id` values with those from the earlier run. In the Python SDK:

```python
client = anthropic.Anthropic()

def find_new(previous_ids):
    current = {}
    for plugin in client.organization.plugins.list(limit=20):
        current[plugin.id] = plugin.name
    new_ids = set(current) - previous_ids
    return current, new_ids
```

Store the keys of `current` for the next comparison. Iterating over the result pulls in every page automatically.

**Minor note.** If a later change adds a `marketplace_id` filter, log a warning on empty results. A marketplace ID that matches nothing in the organization returns an empty page instead of an error, so a typo looks like a marketplace with no plugins.